Yuki, a member of the Model Context Protocol (MCP) Governance Working Group, thinks one of the group's success targets should be more ambitious. She has drafted new wording and is unsure who must agree before the charter can change.

Updates to the Governance Working Group charter follow the charter amendment process defined for all MCP groups: a Lead or a Core Maintainer makes the proposal, and Core Maintainers approve it. Inside this group the order is fixed, with Working Group consensus coming first and Core Maintainer approval second. As a member who is not a Lead, Yuki should bring her draft to the group, win consensus, and have a Lead or Core Maintainer propose it. Her change alters the charter's meaning, so the shortcut for editorial fixes such as typos does not apply. Once approved, the amendment is recorded in the charter's Changelog.